**Q: I'm signed in with an `org:admin` token. Surely that covers uploading through the Files API and starting a Managed Agents run as well?**

No. A token whose only scope is `org:admin` manages a Claude Console organization, and it can't call Claude. An Admin API key has the same limit: it works with the APIs that manage and report on an organization, such as the Admin API and the Compliance API.

The API key for the APIs that call Claude, including Messages, Files, and Managed Agents, is a Developer API key. You won't see that full name in the Claude Console, which labels this kind of key simply "API key" and lists these keys on its **API keys** page. Use one of those for your uploads and agent work.